A volunteer program has to define its positions, bring new people on board, stay in touch with them and keep records. Each of those needs gets its own deliverable from Claude in Claude Academy's volunteer management example: positions are covered by a role descriptions document, new volunteers by a complete onboarding guide, messages by a communication template library, and records by an Excel volunteer tracking system. That makes four core deliverables in total.